A contributor rewriting a month-end skill has deleted a line that called one accounting product the main choice, and now he needs wording that still tells the reader which books get read. The connector neutrality rule of Anthropic's small-business plugin for Claude (`shared/connector-neutrality.md`) supplies replacements for ranking words. It prescribes four phrases: "whichever is connected," "the connected ledger," "a ledger (MYOB, NetSuite, QuickBooks, Xero, or Zoho Books)," and "the one the owner named as source of record." The source of record is the connector the owner names, when two are connected in one category, for any figure that must come from a single place, such as a cash balance. The ledger list is alphabetical, the order every list in the plugin uses when more than one connector is named. These phrases keep same-category connectors as peers while still saying what the skill runs on.